The Up arrow key took on an improved role in Claude Code 2.1.73, released March 11, 2026. Pressed after the user had interrupted Claude, it did two things in a single step: it restored the prompt that had been interrupted, and it rewound the conversation. The change concerned the moment right after an interruption.